# One managed MCP server entry across Windows, macOS and Linux in Claude Desktop

A mixed fleet may need an MCP server's command, arguments, environment or helper to differ by operating system. Claude Desktop v4.29.0 (2026-10-27) made that possible within a single local, remote or web search entry, which falls back to its own value for whatever is not overridden. Devices on earlier releases run with the entry's own settings everywhere. Check each system's values closely: an error under Linux, for example, removes the server from Windows and macOS devices too. The field in the `managedMcpServers` entry is `platformOverrides`.